Admin API support on Claude Models on Google Cloud (Anthropic managed) comes without Admin API keys. You can manage workspaces through the Admin API, or in the Claude Console, but a key isn't how those requests authenticate. The restriction isn't limited to administration: API keys of every kind are unsupported on this offering. Google Cloud credentials authenticate the calls instead, whether they manage a workspace or send a message.